**I assumed the claude-tag-oncall plugin ships one standard severity scale that overrides whatever our team uses. Is that right?**

No, the precedence runs the other way. The investigation checklists of the `incident-investigate` skill start from the observation that every org names and cuts its severity levels differently. They tell Claude to use the team's own levels, in the team's words, as stored in the oncall memory (the shared notes in which the `oncall-init` setup skill records each team's details). Those levels take precedence over the checklist's generic guidance. The generic guidance has two uses only: reasoning towards a guess when the oncall memory says nothing on the matter, and building an argument when Claude needs to make the case for a particular level.